Whether an agent runs on `claude-haiku-5-5`, `claude-sonnet-5-6` or `claude-opus-4-8`, its major state changes can be reported to an application without polling, and that reporting is a beta capability in every case. Webhooks cover all models and are in beta on each one. The API that Claude Platform lists as supporting them is the Managed Agents API.